Suppose a job in Claude Managed Agents needs `web_search` or `web_fetch`, and the sites it will use are already known. Those sites belong in up to two places. On the web tool side, they go in `allowed_domains`. On the environment side, which applies when the environment uses `limited` networking, they must also appear in `allowed_hosts`.